Helen manages the Claude account at claude.ai for a logistics company and is assigning seats before Claude reaches the Slack workspace. The dispatch leads want to message Claude privately, while most staff only plan to ask questions in team channels. She needs to know whose seats matter.

With Claude Tag, the Claude agent in Slack, a one-to-one direct message (DM) runs on the person's own Claude account, so that person's seat has to qualify. A user needs one of the following:

- a seat that includes Claude Code, or
- on the Enterprise plan, Cowork access on a **Standard** seat or a usage-based **Chat** seat.

Mentioning `@Claude` in a real channel doesn't depend on seat type. Helen therefore checks the dispatch leads' seats against these conditions, and the channel-only staff can mention `@Claude` in channels with whichever seat they hold.